A small drop in score bought two gains in Anthropic's published runs: earlier completion and lower cost per task. The change behind them was informational. The prompt told Claude that time mattered, and the conversation displayed how much time had passed. Developers on the Claude API can try this elapsed-time technique when wall-clock time is important to them. Since the published result is directional, run it against an eval to see whether the score cost is acceptable for the workload.